**My plugin's eval cases need Claude to edit files and run the npm tests. How do I permit that in Claude Code?**

Grant the tools with `--allow-tools` when you run `claude plugin eval`. Five built-in tools need this kind of grant: `Bash`, `Write`, `Edit`, `WebFetch`, and `WebSearch`. For your situation:

```bash
claude plugin eval . --allow-tools Write Edit "Bash(npm test *)"
```

That command allows `Write`, `Edit`, and shell commands beginning with `npm test`. The grant covers every case in the run, not a single case. Because it includes `Bash`, the commands execute under Claude Code's OS-level sandbox, and a machine without a sandbox backend will refuse the runs.